**Can't I just retry the same request when Fable 5 refuses?**

*Our backend already has generic retry logic. I was planning to let it resend on a refusal like any other failure.*

Resending to Claude Fable 5 gets you another refusal. The content that triggered the block is still in the conversation history, so submitting it to the same model sets off the block again.

When a response comes back with `stop_reason: "refusal"`, do two things:

1. Retry the request on the fallback model, Opus 4.8 (`claude-opus-4-8`).
2. Set a separate indicator so your router stays on the fallback model for the rest of that conversation.

If you use the Anthropic Python SDK's refusal-fallback middleware, reusing one `BetaFallbackState` across turns keeps follow-ups pinned to the model that accepted the request.